`limited` cloud sandboxes in Claude Managed Agents (beta, header `managed-agents-2026-04-01`) restrict some of the calls that sandbox code makes to the Claude API. A restricted call fails with a 400, 403 or 404 status. The 400 and 403 sandbox-restriction errors appear even when the request carries a valid API key. When one of those restriction messages comes back, the remedy is to move the affected Claude API call out of the sandbox.